**We have a sync job hitting several Plugins API endpoints. I assumed each endpoint gets its own rate limit, so listing installation settings won't eat into the rest?**

It does eat into the rest. List Plugin Installation Settings (`GET /v1/organizations/plugins/{plugin_id}/installation_settings`) is limited to 300 requests per minute, and that allowance is shared by all Plugins API `GET` and validation requests. The count is kept for the organization the key was created in. If the key has no organization of its own, the parent organization is the one counted. Budget the sync job against the combined total of those calls. Setting `limit` to its maximum of 100 instead of the default 20 reduces the number of pages the job fetches. The Plugins API serves Claude Enterprise organizations only.